Kwame administers Claude Code for a Console organization and has drafted a list of approved chat integrations as plain names, "telegram" and "internal-alerts". Before deploying it, he wants to know the shape each entry must take.

He is configuring Claude Code channels, the research preview feature in which MCP servers installed as plugins push events into a running session. The managed setting `allowedChannelPlugins`, available to Team, Enterprise, and Console admins, lists which plugins can register. Each entry is an object that names both the plugin and the marketplace it comes from:

```json
{
  "channelsEnabled": true,
  "allowedChannelPlugins": [
    { "marketplace": "claude-plugins-official", "plugin": "telegram" },
    { "marketplace": "acme-corp-plugins", "plugin": "internal-alerts" }
  ]
}
```

The first entry approves an official plugin, and the second approves one from a company marketplace. `channelsEnabled` must be `true` for the list to apply.